**Three parties, three jobs in setting up a customer's key**

One party creates, one registers and one encrypts. The customer makes a fresh key inside their own cloud account and passes its details along. The platform company, which carries that customer's Claude traffic, takes those details to Anthropic, speaking with its account team first while the feature is in beta. Anthropic applies the key to certain data at rest. This division of work describes the customer-held key in Enterprise Frontier Safeguards (EFS) on Claude Platform, which can sit in AWS KMS, Google Cloud KMS or Azure Key Vault.